**I'm plugging our own traffic into a spreadsheet. What per-token rates did Anthropic use in its Claude content moderation cost estimate?**

The estimate uses prices per MTok, meaning per million tokens, with separate input and output rates:

- Claude Haiku 5.5: $0.10/MTok for input and $0.50/MTok for output
- Claude Opus 5: $5.00/MTok for input and $25.00/MTok for output
- Claude Opus 4.8: $5.00/MTok for input and $25.00/MTok for output

Multiply each rate by your token volume in MTok and add the two results. In Anthropic's example of 1 billion posts per month, Claude Haiku 5.5 works out to 28,600 MTok × $0.10 plus 1,500 MTok × $0.50, or $3,610 USD. The two Opus models share identical rates and each reach $180,500 USD. Actual costs might differ from these estimates.